# Worked Example: An "Open in Claude Cowork" Link for a Quarterly Update

A team's planning tool needs a button that starts a Claude Cowork session in Claude Desktop (macOS, Windows, or Linux) for drafting a Q2 update. The button uses a deep link, a `claude://` URL that Claude Desktop opens.

**The request.** `claude://cowork/new` starts a new Cowork session, and its optional `q` parameter prefills the composer. Values are URL-encoded, so "Draft the Q2 update" becomes `Draft%20the%20Q2%20update`.

**The materials.** The notes are in `/Users/me/docs/notes.md`. Cowork links take `folder` and `file` as optional absolute paths to attach:

```
claude://cowork/new?q=Draft%20the%20Q2%20update&folder=%2FUsers%2Fme%2Fdocs&file=%2FUsers%2Fme%2Fdocs%2Fnotes.md
```

**A second folder.** The figures are stored in `/Users/me/reports`. Attaching more than one folder means repeating the parameter, and `file` repeats the same way:

```
claude://cowork/new?q=Draft%20the%20Q2%20update&folder=%2FUsers%2Fme%2Fdocs&folder=%2FUsers%2Fme%2Freports&file=%2FUsers%2Fme%2Fdocs%2Fnotes.md
```

**What the user sees.** Claude Desktop asks for confirmation of each folder before using it. Folders supplied by a link count as untrusted, so the dialog appears even for a folder the user trusted previously.

**Trying links from a command line.** Before wiring up the button, a short test link shows that `claude://` URLs reach Claude Desktop. The command is `open "claude://claude.ai/new?q=Hello"` in macOS Terminal, `start "" "claude://claude.ai/new?q=Hello"` in Windows Command Prompt, and `xdg-open "claude://claude.ai/new?q=Hello"` in a Linux terminal.